Running `drop_block_probe.py` replays a captured conversation against the Claude API with the preserved-thinking controls switched on. Preserved thinking, on models such as Claude Opus 5.5, is the check that a returned `thinking` block still matches the conversation that produced it. The probe logs what the API dropped and the reason, both per turn and per conversation. Its `--self-test` option uses three requests to prove that the check is running and exits non-zero if it is not. The script is dependency-free Python 3, and its live modes need credentials.